**Q: Preflight checklist before repeating setup on a Claude Enterprise MCP tunnel?**

Check two things.

First, the token. Work out whether setup needs one, for example to add its certificate authority (CA) to the tunnel. If it does and has none that is valid, switch to the procedure for running setup with a new token.

Second, existing state. Keep the `mcp-tunnel` Secret on Helm and Argo CD, and keep `data/` on Docker Compose. Either can hold a CA that is already on the tunnel, and setup keeps that CA.

Note also that setup doesn't run when your certificate option is your own server certificate, and that research preview tunnels need release 3.0.0 or later for these repairs.